On Monday morning Chloe types `ultracode` into a Claude Code prompt and no multi-agent run starts. The `/workflows` view is unavailable, and `/effort` is missing a toggle she uses. She suspects a broken install.

These symptoms match dynamic workflows being disabled, either in her own settings or by her organization. Dynamic workflows are scripts Claude writes to orchestrate many subagents. With them turned off, the `/workflows` progress view, the workflow commands and the `/workflow-authoring` skill are all unavailable. The `ultracode` keyword stops triggering a run, and the **Ultracode** toggle is removed from `/effort`. Disabling does not stop a run that was already in progress; that run keeps going. Chloe can check the Dynamic workflows toggle in `/config`, look for `"disableWorkflows": true` in `~/.claude/settings.json`, and see whether `CLAUDE_CODE_DISABLE_WORKFLOWS=1` is set.